**Q: So a colleague sent me a PDF full of pictures and I just want the pictures out, quickly, without them getting degraded. Is there a one-liner for that?**

There is. `pdfimages`, a command-line tool from poppler-utils, does it with the `-all` flag:

```bash
pdfimages -all document.pdf images/img
```

The advanced reference of the pdf skill in Anthropic's anthropics/skills repository lists this as Method 1 for extracting figures and images from a PDF and labels it the fastest. The command extracts all images with original quality. Replace `document.pdf` with the name of your file. The same reference describes a second method, rendering pages with pypdfium2 and processing the result as an image, but `pdfimages -all` is the one it marks as fastest.